Before copying the issue triage workflow from the Claude Code Action solutions guide, a DevOps engineer named Lucía wants two answers: which commands Claude is allowed to run, and whether her repository needs any extra files.

The allowed commands are set in `claude_args`, the input that passes arguments such as `--allowedTools` to Claude. The triage example lists two scripts there:

```yaml
claude_args: |
  --allowedTools "Bash(./scripts/gh.sh:*),Bash(./scripts/edit-issue-labels.sh:*)"
```

The first script is used for viewing issues, searching them and listing labels, and the second adds labels. As for extra files, the answer is yes. The workflow requires `scripts/gh.sh` and `scripts/edit-issue-labels.sh` to exist in the user's own repository. Examples of them are in the `scripts/` directory of the anthropics/claude-code-action repository, so Lucía starts from those and commits both scripts alongside the workflow.